The IT lead at a dental group has four staff requests on his desk: link Claude to outside apps, ask questions across company sources, let Claude work in the browser, and add skills for recurring tasks. The group runs Claude Enterprise with HIPAA compliance activated and Anthropic's Business Associate Agreement (BAA) accepted.

The first three requests correspond to MCPs/Connectors, Enterprise Search ("Ask Your Org") and Claude in Chrome. For each of these integrations, third-party data flows are not covered by Anthropic's BAA. The fourth request is Skills, which are available in Claude Enterprise but not covered under the BAA either. He should record all four as outside the agreement when he decides what to turn on. Work that needs coverage belongs in eligible core chat features such as Chat, Web search or Research.